Granting table access to the servers' database role can bring risk detection into a self-hosted Claude Managed Agents console. For a migration that you run manually, name the servers' role in `CMA_STORE__MIGRATE_GRANT_TO`, execute `cma-server migrate` as the tables' owner role, and finish by restarting the servers. A Kubernetes deployment instead takes the role's name in the values file under `migrate.grantTo`, after which you apply the change. This fix applies when the startup log contains `lacks privileges` or `could not be checked`.